**Recalling earlier decisions in a Claude Code session**

Questions such as why Claude chose an approach earlier, or what a function it already read does, can be answered from the session's existing context. Your messages, Claude's replies and the collected tool results are all there. Claude Code offers a side question for this purpose, asked with `/btw`. The limit is that no tools are available to it: if the answer depends on a file Claude hasn't read, the side question can't open that file and works only from what the context contains.